**Stopping a tool call from a Claude Code hook without valid JSON**

To prevent an action from a Claude Code hook script, write an explanation to stderr and exit with code 2, which Claude Code classifies as a blocking error. This only stops the action on events that are able to block. A `PreToolUse` hook needs no JSON for it. Even malformed or schema-invalid JSON on stdout leaves the block in place, and so does plain text or no output at all, with the stderr text serving as the stated reason.

```bash
echo "Blocked: can't read hook input" >&2
exit 2
```